**Q: We just listed our bot and switched the repo to On. There's a backlog of bot PRs that were already open. Will PR Steward sweep through them now?**

Not by itself. Claude Code's PR Steward doesn't start automatically on a bot's pull request on github.com that was already open when you listed the bot in the `steward:` block of `.claude/skills/steward/SKILL.md`, or when the repository was set to **On**. That holds as long as the pull request hasn't been pushed to, reopened, or marked ready for review since then.

For each pull request in the backlog, you have two options:

- Comment `@claude steward` on it.
- Have the bot push again so that the checks run again.